A consultancy builds the same meeting notes tool for five clients, and each one buys Claude through a different cloud. Its .NET lead needs to know what to add to each project. The Anthropic C# SDK delivers cloud support in separate packages, one per platform:

| Client's platform | Package |
| --- | --- |
| Microsoft Foundry | `Anthropic.Foundry` |
| Amazon Bedrock | `Anthropic.Bedrock` |
| Claude Platform on AWS (beta) | `Anthropic.Aws` |
| Claude Models on Google Cloud (Google managed) | `Anthropic.Vertex` |
| Claude Models on Google Cloud (Anthropic managed; client in beta) | `Anthropic.GoogleCloud` |

Two pairs are easy to confuse. Amazon Bedrock and Claude Platform on AWS have different packages. On Google Cloud, who manages the offering decides the choice: Google managed means `Anthropic.Vertex`, and Anthropic managed means `Anthropic.GoogleCloud`.